A logistics company lets Claude look up shipments in an internal warehouse system through an MCP tunnel in Claude Enterprise. The platform engineer notices an expiry date on the tunnel's certificate authority (CA), the certificate that signs the proxy's server certificate, and assumes the installed software will roll it over by itself.

It won't. The tunnel stack does not renew the CA, and once the CA expires, requests through the tunnel fail. Someone has to replace it, and the deadline depends on where the CA came from. In general, the replacement must be complete before the CA's expiry date. A team that supplied its own CA together with its key has an earlier deadline: it must finish more than 90 days before expiry. If this engineer's company handed over a CA and key at deployment, the calendar reminder belongs well ahead of that 90-day mark.